Some plugins can fail to load in a Claude Tag session although each update to its Bundles was accepted. A session stops loading at 200 plugins, counted over every Bundle it uses together. That session limit is independent of the other 200 in Claude Tag, the cap on distinct IDs in a request that adds a plugin to a single Bundle through the Claude Tag API, which is in beta and available only to Claude Enterprise organizations.